**Q: I read that Claude Code provides its own `gh` on self-hosted runners. I assumed it overrides the GitHub CLI we installed. Doesn't it?**

No, the installed one wins. In a Claude Code self-hosted environment (public beta, Team and Enterprise plans), when `gh` is on the `PATH` that Claude Code starts with, the session has that `gh` and no built-in `gh`.

To use the built-in one, leave the GitHub CLI out of the runner image. The built-in `gh` is for runners that use Anthropic-managed git, where Anthropic serves the session's git and supplies the GitHub credential. It requires Claude Code v2.1.287 or later in the image and supports only `gh api`. Anthropic decides per session whether it's provided, and setting `CLAUDE_CODE_DISABLE_NONESSENTIAL_TRAFFIC` in the session environment removes it.